# Memo to a new teammate: checking Claude's work after it answers

Welcome aboard. You will be maintaining our recipe-card generator on the Claude API, so here is how we look for hallucinations, by which I mean text that is factually wrong or doesn't match the context we sent.

Anthropic sorts its techniques into two sets. The basic strategies are allowing Claude to say "I don't know", grounding in direct quotes, and verifying with citations. The advanced ones are chain-of-thought verification, best-of-N verification, iterative refinement and external knowledge restriction. Four of these help once a draft exists.

**Inside the same prompt.** We tell Claude to write the card using only the chef's notes, then to review every claim and find a direct quote in the notes to back it. A claim without a quote gets deleted, and empty [] brackets mark the gap. Anthropic's example applies this pattern to a product press release.

**In a follow-up prompt.** Iterative refinement means handing Claude its own output and asking it to verify or expand on those statements. That can surface inconsistencies, such as an ingredient list and a method that give different amounts, and correct them.

**Across several runs.** For best-of-N verification, send one prompt multiple times and lay the outputs side by side. If the oven temperature changes between them, that could point to a hallucination.

**In the reasoning.** When an answer looks wrong, use thinking with `display: "summarized"` and go through the summarized reasoning in the `thinking` blocks. This is chain-of-thought verification, and it can show you faulty logic or assumptions.

None of this eliminates hallucinations, so we always validate the critical details on a card ourselves.